Somewhere else is an answer to a question that the Claude Console may ask during API key creation, about where the user's code runs. The Claude Academy course "Building with the Claude API" has learners pick Somewhere else when that question appears, and then continue to the Create key dialog to fill in the key's details.